# Worked Example: Asking /setup-zoom-mcp for a Plan

Suppose a developer wants Claude to work with Zoom data and is unsure whether Zoom MCP (Model Context Protocol) suits the job. The developer has installed the partner-built Zoom plugin from Anthropic's knowledge-work-plugins GitHub repository. That plugin contains the setup-zoom-mcp skill, at `partner-built/zoom-plugin/skills/setup-zoom-mcp/SKILL.md`, whose purpose is to judge when Zoom MCP is the right fit and to give Claude a safe setup plan.

The skill is called in the form `/setup-zoom-mcp $ARGUMENTS`, and its argument hint reads `<AI workflow or MCP use case>`. The developer replaces `$ARGUMENTS` with a short description:

```text
/setup-zoom-mcp AI workflow over our team's Zoom data
```

The skill gives Claude a five-step workflow. After the first three steps have dealt with the goal and with the roles of MCP and the REST API, two steps remain. Step four tells Claude to call out constraints of three kinds: auth, scope, and client capability. Step five tells Claude to finish with a minimal proof-of-concept sequence.

According to the skill's output specification, the developer should receive a recommended MCP strategy and a statement of connector expectations. If the workflow also requires REST, the output includes hybrid boundaries, a hybrid being an architecture that uses both the REST API and MCP. Risks and setup notes follow, and relevant skill links complete the list of five output items.